**Briefing: reading paths exactly in the Zoom plugin's Whiteboard reference**

**What the file is.** Anthropic's knowledge-work-plugins GitHub repository contains the Zoom plugin, a partner-built plugin for Claude. Within its rest-api skill, `skills/rest-api/references/whiteboard.md` inventories the endpoints of the Zoom Whiteboard API. Methods and paths in it are generated from the `paths` object of Zoom's official API Hub OpenAPI document, https://developers.zoom.us/api-hub/whiteboard/methods/endpoints.json. Three groups of entries need close reading.

**An unusual spelling.** Among the Archiving endpoints, the one that lists a whiteboard session's activities appears as `GET /whiteboards/sessions/{seesionId}`, with the parameter written `seesionId`. The other two Archiving endpoints are `GET /whiteboards/sessions`, which lists whiteboard sessions, and `GET /whiteboards/sessions/activity/download/{path}`, which downloads a whiteboards activity file.

**A singular path segment.** Whiteboard collaborators are managed at `/whiteboards/{whiteboardId}/collaborator`, with no final "s". Three methods share that path. `GET` returns the collaborators, `PATCH` updates them, and `POST` (`AddAWhiteboardCollaborator`) shares the whiteboard to new users or team chat channels. Removing someone takes a longer path that names the collaborator: `DELETE /whiteboards/{whiteboardId}/collaborator/{collaboratorId}`.

**One path with opposite actions.** Moving whiteboards to a project and removing them from it use the same template, and only the method differs:

```
POST   /whiteboards/projects/{projectId}/whiteboards
DELETE /whiteboards/projects/{projectId}/whiteboards
```

The `POST` is `Movewhiteboardstoproject`, which moves whiteboards to a project. The `DELETE` is `Removewhiteboardsfromaproject`, which removes whiteboards from a project. Unlike the collaborator removal above, this `DELETE` path does not end in the ID of the item being removed; `projectId` is its only path parameter.